**Swapping tools in the middle of a Claude tool runner run**

An agent that adds a tool or rewrites its system prompt midway conflicts with message threads, the beta Messages API feature that the SDK's beta tool runner uses by default where the platform and SDK release support it. On a thread, `system` and `tools` stay as they were at creation. There are two fixes. The first builds a fresh runner at the moment of change, which starts a new thread. The second disables threading when the runner is created, through its `thread` option:

```typescript
toolRunner({ ..., thread: false })  // TypeScript
```

```python
tool_runner(..., thread=False)  # Python
```